# How to label Claude in your interface when you integrate Claude Managed Agents

Partners who build on Claude Managed Agents (beta) are free to leave Claude's name out of their product. Once the name appears, Anthropic's branding guidelines determine which wording is acceptable. These steps take you from a blank label to an allowed one.

**Step 1: Find where the label sits.** The allowed forms depend partly on context, so note whether the text is a dropdown option, an entry under a menu heading, or the name of an agent that you already ship.

**Step 2: For a dropdown, write "Claude Agent".** This name is allowed, and it is the preferred choice for dropdown menus.

**Step 3: Under a heading that reads "Agents", the short form works.** Plain "Claude" is allowed when the menu around it is already labeled "Agents". The heading is the condition for this form.

**Step 4: For an agent that already has a name, keep that name in front.** The pattern is "{YourAgentName} Powered by Claude". A scheduling assistant called Tidewell would become "Tidewell Powered by Claude".

**Step 5: Search your strings for four disallowed names.** Remove "Claude Code", "Claude Code Agent", "Claude Cowork" and "Claude Cowork Agent" as names for your agent. The allowed "Claude Agent" and the disallowed "Claude Code Agent" differ by a single word, so a quick visual scan can miss the mistake.